Three new backend actions are going into an online shop's support agent: look up an order, delete a customer's saved designs permanently, and issue store credit. Shoppers' chat messages are relayed to the agent, and the developer must decide how freely each action can fire.

In Claude Managed Agents these are custom tools, run by the shop's application, and each takes a `permission_policy`. The recommendation is `auto` for each new custom tool whose client checks `evaluated_permission` on `agent.custom_tool_use` events and runs only allowed or approved calls. The order lookup fits that.

`always_ask` is recommended in three cases: where a person must approve, where the tool's effects can't be undone, and where relayed end-user text alone should not make the tool run. Permanent deletion falls under the second case. Store credit falls under the third, since a shopper's message should not be enough to trigger it.